**Direct HTTPS links in the `view-pdf` skill**

The `view-pdf` skill, included in the PDF Viewer plugin of the GitHub repository anthropics/knowledge-work-plugins, can open any direct HTTPS PDF URL. It gives bioRxiv, Zenodo and OSF as examples and attaches a condition: "use the direct PDF link, not the landing page". The address goes in the `url` parameter of `display_pdf`, the tool that opens a document in the interactive viewer. arXiv is listed separately, since its `/abs/` URLs auto-convert to the PDF.